Beating one Claude model at its default effort is too low a bar for a setup that combines models. The comparison is against that model's entire curve of score versus spend, across effort levels. If changing effort closes the gap, no second model is needed; if it can't, add the multimodel strategy that fits and re-run the test suite. Producing those curves on your own tasks, for each model tier, is the baselining step of measuring a workload.